**Post-incident review: a debug line that printed a compaction summary (Go, beta)**

*Background.* A support bot calls Claude Opus 5.6 (`claude-opus-5-6`) through the Anthropic Go SDK and uses compaction, a beta Claude API feature whose output includes a summary of the conversation. A request that manages its own context this way is an `anthropic.BetaMessageNewParams` carrying a `ContextManagement` value and the matching name in `Betas`, and it goes out through `client.Beta.Messages.New`. The bot enables compaction with an edit struct that has no fields filled in:

```go
params := anthropic.BetaMessageNewParams{
    Model:     "claude-opus-5-6",
    MaxTokens: 16000,
    Betas:     []anthropic.AnthropicBeta{"compact-2026-01-12"},
    ContextManagement: anthropic.BetaContextManagementConfigParam{
        Edits: []anthropic.BetaContextManagementConfigEditUnionParam{
            {OfCompact20260112: &anthropic.BetaCompact20260112EditParam{}},
        },
    },
    Messages: history, // []anthropic.BetaMessageParam
}
```

*What happened.* While chasing an unrelated bug, an engineer added `log.Printf("%+v", resp.Content)` after each call. On turns where compaction took place, the content included an `anthropic.BetaCompactionBlock`, so its summary went into the log. That summary can hold secrets and belongs neither in logs nor on a user's screen.

*Fix.* The dump was removed. The bot now detects the block by type-asserting `block.AsAny()` and records only that one arrived:

```go
resp, err := client.Beta.Messages.New(ctx, params)
if err != nil {
    log.Fatal(err)
}
params.Messages = append(params.Messages, resp.ToParam())

for _, block := range resp.Content {
    if _, ok := block.AsAny().(anthropic.BetaCompactionBlock); ok {
        fmt.Println("compaction block")
    }
}
```

*What stayed the same.* The history update did not change. The reply is still appended with `resp.ToParam()`, which is the SDK's round-trip method for beta responses; a reviewer who searched for a `NewBetaAssistantMessage` function found none, because the Go SDK does not have one.